Setting up Visual Editing, designing schemas, and building or optimizing GROQ queries are tasks that one plugin in the Claude marketplace on claude.com is meant for. The same plugin also serves for querying content on the Sanity content platform and for authoring it. A person who needs any of these jobs done would look for the plugin named Sanity.